Lessons in a language-tutoring app last about an hour, and the vocabulary vendor ships updates whenever it likes. The developer worries that a tool available at the start of a lesson will be renamed or gone by the end.

The worry is valid, because a Model Context Protocol (MCP) server can change its tools at any time. The MCP connector in the Messages API has a beta capability for this: pinning a server's tool list. With the `mcp-client-2026-09-15` or `mcp-client-2026-11-21` beta header, the API records the list that each server returns, and you can pin it. A vendor update then doesn't alter what Claude receives partway through the lesson.

Send only one of the two headers, and one that your platform accepts. Return each assistant message unchanged so the recorded list is reused, or copy the list into the `tools` field of the server's `mcp_toolset`.